Rosa runs marketing for a small bicycle maker. This season she needs animated posts for social channels, a short ad campaign and a video showing off a new frame, and she wants to know whether one tool is meant for all three.

Jitter is a motion design platform, and its listing in the Claude marketplace names the teams and the work it is aimed at. According to that listing, creative, brand and marketing teams use Jitter to make social content, ad campaigns, product videos, animated graphics and UI animations at scale. Rosa's three jobs match the first three items. The listing belongs to the Jitter connector, which brings Claude into a user's Jitter files, so Rosa can ask Claude to create animations from her ideas and briefs and then refine them in Jitter.